Activation went smoothly for a water utility's Amazon S3 bucket, so `already_registered` is a surprise when the engineer links it to the workspace of a meter-reading Q&A tool.

In Enterprise Frontier Safeguards (in beta), the Admin API attach request for External Storage can fail that check too, and the response depends on the field that failed. For `safeguards_storage`, the activation fix applies. If another organization has used the AWS account, confirm that Anthropic's setup file for this bucket was deployed and activate again. If that fails, or no other organization used the account, register a new bucket name with its own key and roles. For `transcripts_storage`, contact the Anthropic account team.

Role names matter as well. When the IAM roles have fixed names, such as `anthropic-efs-ingest`, this failure at attach can also mean another organization has used the AWS account.